At Jonas's agency, a new Claude API workspace is opened for each client. He wants traces from all of them, future ones included, apart from a noisy sandbox, and he is tired of keeping a checklist.

The `workspaces` object of a Claude API telemetry destination (a registered OpenTelemetry endpoint) has three types. `all` has no list and covers every workspace of the organization, including the default workspace, archived ones and those created later. `include` covers the workspaces on its list and no others. `exclude` covers everything except the listed workspaces, and a workspace created later is covered until it is added to the list.

`exclude` fits Jonas. He sends this to `POST /v1/organizations/telemetry_destinations`, with the sandbox's real ID in place of the placeholder:

```json
{
  "endpoint_url": "https://gateway.example.com",
  "workspaces": {
    "type": "exclude",
    "workspace_ids": ["wrkspc_..."]
  }
}
```